The Claude Tag API, in beta under the header `experimental-claude-tag-2026-10-21`, changes Claude Tag settings so that nobody has to edit each Slack channel in claude.ai. Those settings cover whether Claude is on in Slack and how it behaves, including its instructions and its model. Only Claude Enterprise organizations have access. Sample code for it expects `ANTHROPIC_API_KEY` to contain an Enterprise Admin API key.